Some agency networks block `api.anthropic.com`, the host that Claude Desktop otherwise uses for its update check. If such an agency keeps automatic updates on in Claude for Government, it should permit two hosts: `releases.claude.com`, which serves the check, and `downloads.claude.ai`, which supplies new versions. It also needs to move the check to the first host by turning on **Check for updates on releases.claude.com**, a **Config** page setting that defaults to off and works from Claude Desktop 1.26832.0 onward.